# Decision guide: matching Claude Desktop on 3P failures to LLM gateway behavior

When Claude Desktop on 3P (third-party) misbehaves behind an LLM gateway, the shape of the failure suggests which gateway requirement to examine.

**Do attempts fail after about five minutes with no bytes received?** Look for a proxy that buffers the provider's SSE (server-sent events) `ping` events. With pings held back, the session sees nothing on the connection and each attempt fails at roughly the five-minute mark. If `inferenceStreamIdleTimeoutSec` was raised, the failure comes later. Raising that key is the right move when the provider needs longer before its first output on a large request. A buffering proxy has to be changed so that it streams events through.

**Does a long request end with an error such as `504`?** A proxy may have ended it. When a proxy's response timeout is shorter than the response takes, the proxy closes the request with its own error. Set the response timeout longer than your slowest complete response, and do so on every proxy and load balancer on the route.

**Is MCP tool search affected?** Confirm that the gateway accepts the tool search headers and fields.

**Is every message affected?** The same tool search headers and fields are worth checking, along with the status that the gateway returns when it refuses them. A refusal with any status other than 400 or 422 affects all messages.

**Is Auto mode affected, or the review of shell commands in Manual mode?** Both depend on the Auto mode review, which the gateway must pass through. A deployment whose users work in **Manual** mode is therefore still covered by this requirement.